For years, a sports statistics site has had a Legacy Zero Data Retention (ZDR) arrangement with Anthropic. Now its developers want the workspace behind their match summaries to store safety data in their own Amazon S3 bucket, and they ask whether the old workspace can be kept.

The goal calls for customer-owned storage in the Enterprise Frontier Safeguards (EFS) beta, and the route depends on the tool. In the Claude Console on Claude Platform on AWS, an organization with Legacy ZDR uses a new workspace, selecting the **Enterprise Frontier Safeguards** card and the bucket while creating it.

With the Admin API, attaching the bucket to a workspace on Legacy ZDR moves that workspace to EFS. The request might fail with a `message` saying that the workspace can't move to your own storage. In that case, create a workspace with the bucket already attached instead.